**Q: After every team sync I end up writing a follow-up email and a status note, and I'm tired of switching windows to do it. A coworker told me that with the Spinach AI plugin I could draft those in the Claude chat itself. Is that true?**

Your coworker is right, going by the plugin's listing in the Claude marketplace. Spinach AI is a plugin that connects Claude to your Spinach AI meeting history, and the listing says you can use that meeting context to draft follow-up emails, project updates and strategy documents without leaving the chat. A follow-up email and a project update are both among the three document types it names. The meeting context the listing describes includes summaries, key decisions and action items from team syncs.